**Prompts that can still block an unattended Claude Code session**

*I set `denyInsteadOfPrompting` to true, so nothing can possibly block the session anymore, correct? I'm about to start it in a fresh repo and leave.*

Not quite. `permissions.denyInsteadOfPrompting` (Claude Code v2.1.319 or later) denies tool calls that would wait on a permission prompt, but two other things can still hold up a Claude Code session:

- the workspace trust dialog
- approval of project MCP servers

Neither is dismissed by the setting, so the session can sit waiting on either one. Start Claude Code in the repository, respond to the workspace trust dialog, deal with any project MCP server approval, and only then leave it running on its own.